**Is Anthropic's BAA open to every customer? And is it related to zero data retention at all?**

It is not open to everyone. Anthropic's Business Associate Agreement (BAA) is only available to customers who use Anthropic's HIPAA-eligible services, including those that qualify for zero data retention (ZDR). ZDR is the arrangement, subject to Anthropic's approval, under which Anthropic does not store a customer's inputs or outputs except where needed to comply with law or combat misuse or harm. The BAA also comes with conditions. Customers of the HIPAA-eligible services are subject to certain configuration requirements and to limitations on which features and integrations are available.